Protection against permanent deletion of `slab/` object versions applies equally to your administrators and to Anthropic in an Amazon S3 bucket used for the Enterprise Frontier Safeguards (EFS) beta. Nobody may call `s3:DeleteObjectVersion` under that prefix, which leaves the lifecycle rules as the one thing able to remove a version for good. The guarantee needs versioning to stay enabled and the bucket policy to keep the statement responsible, `NobodyHardDeletesSlabVersions`.